**Q: Our eval harness for a Claude API app multiplies total tokens by one blended price. We also add the grading model's spend to each variant's total. Anything wrong with that?**

Both habits distort the comparison. A flat assumed rate ignores which model served each row and how many tokens were cached. Compute cost from the tokens you recorded and the row's actual model, applying that model's cache rates. The price of a cache read differs by model, so one figure can't cover every row.

The grading model, usually called an LLM judge, needs its own fields: record `judge_model` and `judge_usage` separately from the usage of the model under test. When judge spend is folded into each variant's total, it can hide or dampen the cost difference between the variants, which is the difference you set out to measure.